**How to Report Pattern Checks with the root-cause-capa Skill**

Step 2 of the root-cause-capa skill, in Anthropic's Claude for Manufacturing plugin, has Claude run its pattern checks in code. The procedure is as follows.

1. **Run four checks.**
   - Statistical process control (SPC) drift on the relevant characteristic, across this run and earlier ones, against computed control limits and run rules.
   - Clustering by material lot, shift, operator, machine and tool change, each set against its base rate.
   - Correlation with a maintenance event, only if Step 1 verified that the data sources' clocks align.
   - Recurrence, carried forward from the search made when the nonconformance report (NCR) was created.

2. **Keep two lists.** Checks that came back clean are reported apart from checks that could not run, because those are different states.

3. **Print the comparisons as well as the limits.** The control limits, the measured value and how many times over the limit it is all come from the same code and go into the figures block, the place where computed numbers are printed. The prose quotes that block. According to the skill, computing a limit in code and then dividing by it from memory is how a correct chart ends up with a wrong sentence beneath it.

4. **Include five SPC rows whenever measurements exist.** They are the centreline, the UCL (upper control limit), the LCL (lower control limit), the basis (which chart, how many points, which runs), and the run rule checked with its result. An in-control process still gets all five, since "computed, no drift found" is a result.

5. **Declare the one exception.** Only a run with no measured characteristic leaves the SPC rows out, and it states this under checks that could not run.